A legal operations specialist is tracing why a contract review landed in a certain folder, and also wonders whether anything judges when looking at another client's files is a good idea. She is studying the matter-workspace skill of the commercial-legal plugin (anthropics/claude-for-legal), which describes itself as a thin file-management layer and disclaims both roles.

On outputs, it does no auto-routing. It tells the substantive skill, the one doing the legal work, which folder is active, and that skill decides where to write and what to put there. The substantive skill is therefore the one she should examine.

On reading across matters, the skill makes no judgment about whether it is appropriate. It reads the `Cross-matter context:` flag in the practice-level CLAUDE.md and obeys it.